**From "how helpful is it?" to "is a source cited?"**

Whether an answer cites at least one source from its context can be checked by reading it, and so can whether it fabricates API parameters. An instruction like "rate helpfulness 1-5" offers nothing comparable to check, so it is too vague for a Claude model acting as an eval judge. Concrete claims of the first kind are the right material for a rubric, the list of criteria given to the judge. That applies equally to single-output (pointwise) scoring and to two-candidate (pairwise) comparison.